**Q: I'm scripting the layout of a new Confluence space and need more than pages. How do I add a folder, a database, and one of those link items that sit in the content tree?**

Each has its own create endpoint in the Confluence Cloud v2 REST API, as listed in the API reference of the confluence plugin in Anthropic's claude-tag-plugins repository. The link item is called a Smart Link, or embed.

```
POST /api/v2/databases   body fields: spaceId, title, parentId
POST /api/v2/folders
POST /api/v2/embeds      body fields: spaceId, title, parentId, embedUrl
```

To fetch or delete a database later, send `GET` or `DELETE` to `/api/v2/databases/{id}`. Folders work the same way at `/api/v2/folders/{id}`. In v2 request bodies, `spaceId` and `parentId` must be strings; a JSON number such as `{"spaceId": 123}` returns a `400`.